`NEXT_PUBLIC_API_URL` sets where a web app sends its requests in the examples of Anthropic's anthropics/commerce-agents repository. It is read in `<app>/lib/api.ts` and defaults to `http://localhost:<API_PORT>`. The launcher `run_demo.py` sets it to the port that the API came up on. Timing differs between the two halves of a demo: the API reads its variables at startup, whereas a web app takes `NEXT_PUBLIC_` values when it is built or its dev server starts.